**Usage page or Cost page? Choosing a report in the Claude Console**

The Claude Console offers two reports for managing API usage and the costs that come with it: Usage (platform.claude.com/usage) and Cost (platform.claude.com/cost). The question being asked decides which one to open.

**"Were any of our requests blocked?"** Open the Usage page. It is where requests blocked for hitting rate limits can be reviewed.

**"What did we spend in total?"** Open the Cost page. Its total cost statistics give overall spending for the selected period, and that total includes web search and code execution costs.

**"Do tool charges appear anywhere?"** They appear on the Cost page, which shows tool use costs along with token cost.

**"Can I get this into a spreadsheet?"** Either page will do it. Each has an export button that downloads a CSV file. Export from Usage for token data and from Cost for spending data, whether the file is for further analysis, a report, or the organization's records.

**"Which person on the team used the most?"** Neither page answers this. It is currently not possible to break down usage or cost by individual users in the Console's reporting.

| Need | Page |
|---|---|
| Review rate-limited requests | Usage |
| Total spending, including web search and code execution | Cost |
| CSV download | Both |
| Breakdown by individual user | Not currently available |